The newest refresh token is the only one an app should store for each user who signs in with Claude (beta) using only sign-in scopes. When the user signs in again with offline access, the approval that lets the app keep its access, that sign-in ends the earlier tokens. The stored token has a second use: the app sends it as `token` to the revocation endpoint, `https://auth.claude.com/v1/oauth/revoke`, to unlink the user and end the sign-in connection, the lasting link to their Claude account.